# Decision guide: Claude Desktop fleets with versions older than v5.1231.0

Claude Desktop v5.1231.0 (2026-11-10) brought three managed configuration changes that behave differently on devices still running an older version.

**Adding `organizationAnnouncement` to a device profile?** Wait until all devices are updated. This `object` key, new in v5.1231.0, carries an announcement with `title`, `body`, `placement` (`inline` or `modal`) and `id`; its JSON form is `appearance.announcement`. One unknown key makes older Linux versions refuse the profile, while older Windows versions refuse a profile that has nothing but unknown keys. Settings made in Setup stop applying in both cases.

**Limiting a local MCP server to certain operating systems?** Version 5.1231.0 let a local `managedMcpServers` entry skip its own `command` if `platformOverrides` supplies one for at least one system, and the server runs only there. Older versions drop that entry. Choose between two options:

- Update all devices, then omit `command`.
- Keep the entry's own `command` and accept that the server runs on every system.

**Keeping people on Code only?** Where `coworkTabEnabled` is `false`, `chatTabEnabled` is not `true` and Code is on, an unset `desktopHome` depends on version and date:

| Version | Launch time | Unset key reads as |
| - | - | - |
| 5.1231.0 | After 12:00 PM PT on November 10, 2026 | `off` (only Code) |
| 5.1231.0 | From 12:00 PM PT on December 17, 2026 | `standard` |
| 4.4212.0 to 4.23118.1 | After 12:00 PM PT on November 10 | `standard` |

Setting the key to `off` avoids the split, since that value stays `off`. If a configuration server sends the settings, set `desktopHome` on the server too.